An engineering manager is puzzled. When he mentions Claude directly in #incident-review, Claude answers. When he asks Claude in a DM to drop a status note into that same channel, it refuses. He checks with the admin, who confirms that every workspace in the channel is paired to the company's one Claude organization.

The behavior is expected in Claude Tag, Claude's Slack presence. #incident-review is shared across several workspaces in the company's Enterprise Grid, and Claude can't write to a Grid-shared channel from a conversation outside it. The restriction holds even when all of the channel's workspaces belong to a single Claude organization and Claude responds to direct mentions inside the channel.

To have Claude post from his DM or another conversation, the manager needs to aim the request at a channel that belongs to a single workspace.